A harness might rewrite earlier turns between requests and still record hardly any breaks, simply because its production conversations on the Claude API seldom include thinking blocks. With so little reasoning replayed, the preserved-thinking check, which drops or rejects blocks whose preceding conversation changed, rarely has anything to act on. Such a result does not clear the harness. Write it up plainly as what it is: low exposure to preserved thinking.